**Finding a sideloaded Claude Office manifest on macOS and Windows**

An admin looking for a sideloaded add-in (one installed from a local manifest) searches in different places depending on the operating system. Windows holds it in the registry, as a value under `HKCU:\SOFTWARE\Microsoft\Office\16.0\Wef\Developer` whose name is the add-in's `<Id>`. A Mac holds it on disk, as `<Id>.manifest.xml` inside the `Documents/wef` folder of each Office app. Those entries are created by `sideload-addin.ps1` and `sideload-addin.sh` respectively, the sideload scripts of Anthropic's claude-for-msft-365-install plugin.